A project without any hookify rules gets getting-started advice in place of a table. Claude is instructed to report that none are configured and then suggest running `/hookify` to analyze the conversation and create rules, writing a file such as `.claude/hookify.my-rule.local.md` by hand, or consulting `/hookify:help` for documentation. A sample invocation is included:

```
/hookify Warn me when I use console.log
```

This empty-state message belongs to `/hookify:list` in the hookify plugin of Anthropic's claude-plugins-official repository.